**Has any customer described how day-to-day work changes once a team adopts Claude Code?**

Simon Last, a co-founder quoted on Anthropic's Claude Code product page, described that change for his own team. He said: "Claude Code is moving our team up a level: we decide what needs to happen, and smooth the process so it can build and verify end-to-end." In his account, the people choose the goals and ease the process, while Claude Code does the building and verifying. Last also described his own role: "A big part of my job now is to keep as many instances of Claude Code busy as possible."